Content format and well-known URI discovery are the two subjects on which Model Context Protocol (MCP) skills work connects to the Agent Skills spec, an external project published at https://agentskills.io/. FastMCP and PydanticAI are also listed among the external projects involved. On the MCP side, the group that handles this coordination is the Skills Over MCP Working Group.